The header value `user-profiles-billing-2026-10-01` opts a Claude API request into the Linked billing beta, in which customers' own Claude organizations pay for usage in a developer's product. Only requests that send `billing_policy` need it. The apps behind this feature rely on Claude Platform OAuth, a Beta Service and therefore prerelease software. Its endpoints, parameters, and behavior can change during the beta, and it might not be suitable for production use.